**Q: Old flags everywhere. Can Claude clean them out safely?**

The LaunchDarkly plugin for Claude handles this through its CodeControl skills, which cover feature flag work. Claude audits your project for flags that are stale or fully launched, then removes finished flags from your code. On safety, the plugin's listing says Claude uses LaunchDarkly as the source of truth during this removal so that production behavior doesn't change. To begin the audit, the listing suggests a question such as "Which flags are stale and safe to remove?"